**Billing worked before and now fails for one customer**

A customer who linked earlier may start getting 403 `user_profile_billing_not_authorized` from the Claude API because their connection to your app has ended. Open your User profiles page and see whether the profile shows as **Unlinked**. If so, the customer must link again before they can be billed, and until then requests can bill only you through `bill_to: "self"`. In linked billing, part of the Claude Platform OAuth beta, the connection status for this state is `disconnected`, and the field that explains the ending is `last_revoked_reason.type`.